**Q: I'm in the New scheduled task dialog in Claude Code Desktop and the "Only on this computer" switch won't turn on. What's blocking it?**

Something in the dialog has already made the task a cloud scheduled task. A selected repository does that, and so does a GitHub event trigger or an API trigger. Clear the repository or the trigger to make the switch available.

**Only on this computer** sits on the **General** tab under **Advanced settings**, below the **Trigger** card. Turning it on makes the task a local one that runs on your machine in a local folder, which you then select in the **Local folder** row.